The renamed-folder prompt in Claude Desktop (macOS 14 or later), which asks whether to keep a renamed or moved folder connected to a cloud session, is answered by clicking a button. Pressing Return does nothing. Pressing Escape counts as **Not now**, the answer that leaves the session without the folder. The prompt also has a time limit: with no answer within 10 minutes, it closes and the session stays without the folder.